# Migration note: what changes when a self-hosted Claude Managed Agents server switches inference providers

The inference provider is the service that answers the model calls of a self-hosted Claude Managed Agents server. The default is the Claude API, and another provider can be configured. A switch leaves some data handling alone and changes the rest.

## What stays the same

You continue to store each session's transcript, meaning its history. Model calls continue to carry the conversation out to the provider. If a model has its own data retention requirement, that requirement follows it to every platform that offers it.

## What changes

The terms and retention settings for what is sent to and returned by the model belong to the provider in use.

**Starting point: the Claude API.** Your organization's data retention agreement and settings with Anthropic govern the calls. An organization with a legacy zero data retention (Legacy ZDR) arrangement has these calls covered just like its other Messages API calls.

**Moving to Amazon Bedrock or Claude Models on Google Cloud (Google managed).** The agreement between your organization and that cloud provider applies, along with the data retention terms in it.

**Moving to Microsoft Foundry.** Two sets of terms matter. Anthropic's data use terms apply to the model calls, whichever of Foundry's two hosting options you pick. Microsoft's terms apply too, to your use of Foundry.

**Moving to a model gateway.** Find out which provider the gateway forwards the calls to, because the terms depend on that provider. A gateway that sends calls to Amazon Bedrock, for example, brings them under your agreement with that cloud provider.